**Q: I mostly use Claude Code through the VS Code chat panel, sometimes the Desktop app. Why is `CLAUDE_CODE_EVEN_MORE_DANGEROUSLY_SKIP_PERMISSIONS` ignored in both?**

The variable has no effect when the VS Code extension's chat panel or the Desktop app runs the session. Removals that target critical paths keep their usual prompt or denial there. Start `claude` in a terminal instead, and an IDE's integrated terminal works for this:

```bash
export CLAUDE_CODE_EVEN_MORE_DANGEROUSLY_SKIP_PERMISSIONS=1
claude --permission-mode bypassPermissions
```

This needs Claude Code v2.1.311 or later. It lets critical-path `rm` and `rmdir` commands, even `rm -rf ~`, run with no prompt in `bypassPermissions` mode, so use it only in an isolated environment whose contents you can afford to lose.